**Showing users why Claude chose an item**

To let users read Claude's reasoning right next to each option in an MCP app widget, a developer can carry that reasoning in the tool's payload. Every item gets a brief explanation of why Claude selected it, displayed as a callout on the card. For Claude to fill it in, the tool description should mention it. The build-mcp-app skill, published in the mcp-server-dev plugin of Anthropic's claude-plugins-official repository, names this per-item field `note`.